**Claude joined a public Slack channel because of its name**

Sometimes Claude appears in a public Slack channel although no member invited it or selected a button in a direct message. The remaining explanation in Claude Tag is that the channel's name fits a pattern an admin configured. To see which patterns are in place, an admin opens Claude Tag settings, goes to the page for the workspace or the **Slack** page, and looks on the **Advanced** tab. The entries to check there are the auto-join patterns.